Making any piece of creative work has baseline costs, and Claude Academy's AI Fluency for Creative Work course sorts them into three kinds: Time, Effort and Resources. The course groups these three under the name Production Constraints. They make up half of the Production Lens, whose other half, Technological Complexity, looks at how technology acts on those same costs.